A continuous improvement lead finds an old defect report bearing the same part number as today's reject and is ready to call it a repeat. The work order on the old report, though, seems to belong to a different part.

Before a prior nonconformance report (NCR) counts as same-part history, the `ncr-writeup` skill in Anthropic's Claude for Manufacturing plugin has Claude check its part label. The old NCR is not same-part history if the consolidated dataset's `ncrs` tab flags it `ncr_part_differs` or `ncr_dated_before_wo`, or if the ERP (Oracle NetSuite or Infor M3) holds a different part for the work order it cites. Claude is then to list it as unreliable, show both parts, and say what it would take to settle the question. The lead's old report would appear that way instead of as a recurrence.